**Will I have to reinstall my skills and set up my connectors again when Claude switches to the single Plugins page?**

No. Connectors, skills, and plugins already installed on your account stay installed, and you can keep using them. Most users and most organizations have nothing to do. Free, Pro, Max, and Ultra plans have the page now, Team plans get it gradually from November 30, 2026, and Enterprise plans in the following weeks.

One exception applies to Team and Enterprise organizations that have Skills turned off. Starting November 30, 2026, that setting also blocks plugins in the Claude Desktop app, so Skills must be turned on before that date if the organization wants to keep plugins there.